`gcloud config set project` tells the gcloud CLI which Google Cloud project to work with. It is the first access step each developer performs for Claude Models on Google Cloud (Anthropic managed). Replace the placeholder `my-project-id` with your own project ID:

```bash
gcloud config set project my-project-id
```

A companion command, `gcloud config get-value project`, shows the project that gcloud is using.